**I'm writing the rollback step for our CMEK rollout on Claude Platform. I put "turn data retention back off in the workspace." Good enough?**

That step won't work. After a customer-managed encryption key (CMEK) is attached to a Claude Platform workspace, you can't turn off data retention for that workspace.

The way back to a workspace that doesn't retain data has two parts:

1. Create a new workspace.
2. Move your traffic to it.

Write the rollback as a migration rather than a settings change. Attaching a key requires a workspace on Standard data retention (30 days) or one using Enterprise Frontier Safeguards (EFS, in beta), because CMEK encrypts stored data.